An ordinary Java for-each loop is enough to walk through a conversation in which Claude Opus 5.6 calls tools, with one `BetaMessage` delivered per iteration. Between iterations, the SDK runs the requested tools and sends the next Claude API request. The object being iterated is a `BetaToolRunner`, part of the Java SDK's beta tool runner. It is returned by `client.beta().messages().toolRunner(...)`, configured below with an existing `getWeather` tool and a maximum of ten iterations.

```java
BetaToolRunner runner = client.beta()
    .messages()
    .toolRunner(ToolRunnerCreateParams.builder()
        .initialMessageParams(MessageCreateParams.builder()
            .model(Model.CLAUDE_OPUS_5_6)
            .maxTokens(1024)
            .addUserMessage("Compare the weather in Denver and Miami.")
            .addTool(getWeather)
            .build())
        .maxIterations(10L)
        .build());

for (BetaMessage message : runner) {
    // Loop body runs once per response.
}
```